The Rate limits page in the Claude Console lets you set a workspace's rate limits by hand, with no call to the Rate Limits API. Open the page at `platform.claude.com/spending/rate-limits`, choose the workspace from the **Workspace** dropdown menu, and click **Edit** next to a model. It is the manual alternative to the API's Set Workspace Rate Limits endpoint.